**Suppose one session on Claude Managed Agents runs with a different model than its agent has. Will the next session inherit that change?**

No. The `model`, `system` and `tools` settings live on the agent object. A session can replace them by passing its `agent` parameter in the `agent_with_overrides` form, and that replacement applies to that single session only. The next session that references the same agent in the ordinary way, for example with `agent: $agent->id` in the PHP SDK, gets the agent's own settings.

An override also doesn't remove the need for an agent: you still begin with `$client->beta->agents->create()`. For the exact PHP shape of `agent_with_overrides`, check the PHP SDK repository or the Managed Agents documentation instead of guessing from cURL or another language.